**I'm about to ask Claude to completely restructure a tracker artifact that already works well. I'm nervous I'll hate the result. Any way to protect what I have?**

Duplicate it first. Open the artifact's title menu and choose Duplicate before you request the big change. You then have two versions of the artifact, the interactive page Claude built for you. With both available, you can compare the restructured tracker against the earlier one, or go back if you prefer how it worked before. After making the duplicate, ask for the restructuring in the conversation, which is where changes to a whole Claude artifact are requested, such as "Group the priorities by owner instead of by day."